**How Claude Tag tests that a gateway tells your tokens from others**

A gateway connected to Claude Tag should turn away tokens meant for someone else and accept the one meant for you. To prove this, it receives two empty `POST` requests at its bare address, with no path appended to the host. It must return 401 or 403 when the token's subject isn't your organization, and 2xx when the token is for your **Control subject**. This pair of requests is the connection check, which you run from the **Connect a gateway** dialog under Federated agent access.